**What does Claude in Chrome show me when it logs sales calls?**

*Curious what the output looks like. Do I just get a wall of text back, or something I can check quickly?*

You get it in two stages. Claude in Chrome first lists the external meetings it found on your Google Calendar, each with its Salesforce match and a status such as "Ready to log" or "Needs input". You then give a quick summary of each call, and Claude turns it into a draft activity log with these parts:

- **Subject**, for example "Discovery Call - Acme Corp"
- **Type**, for example "Call"
- **Related To**, for example "Acme Corp - New Business"
- **Description**, containing the discussion points and next steps

The drafts are there for your review before records are created.